**Is there a ready-made Claude walkthrough for planning a home renovation, and how long does it take?**

Claude Academy has a use case called "Turn inspiration into design plans." It is listed as a personal task done in Claude, with a time of 15 minutes. The starting point is the design inspiration you have already saved, and the result is a personalized, cost-effective renovation plan with a balanced investment strategy. The worked example is a kitchen renovation: the person uploads images of kitchens they love, Claude identifies the style and researches materials, and the output is a spreadsheet workbook. The walkthrough also covers follow-up prompts and troubleshooting tips.